Kwame is a DevOps engineer scripting the setup of a new project on the Claude API. The script needs a container for the sign-in details that the project will use, and it must be able to find, edit and remove that container later.

The Claude API beta provides vaults, the resource under which credentials are nested. Six endpoints manage a vault itself:

```
POST   /v1/vaults                      Create a Vault
GET    /v1/vaults                      List Vaults
GET    /v1/vaults/{vault_id}           Retrieve a Vault
POST   /v1/vaults/{vault_id}           Update a Vault
DELETE /v1/vaults/{vault_id}           Delete a Vault
POST   /v1/vaults/{vault_id}/archive   Archive a Vault
```

In these paths, `{vault_id}` is the ID of one vault. Kwame's setup step uses `POST /v1/vaults`, and his edit step uses `POST` as well, directed at the vault's own path. For teardown he has two distinct operations to choose from: `DELETE` on the vault's path, or `POST` to its `/archive` subpath.